**Paging inputs in the mcp-builder TypeScript sample tool: what are they called, and what are the bounds and defaults?**

They are `limit` and `offset`. The sample search tool in Anthropic's mcp-builder Node/TypeScript guide, written for v1 of `@modelcontextprotocol/sdk`, declares both as Zod integers:

```typescript
limit: z.number()
  .int()
  .min(1)
  .max(100)
  .default(20)
  .describe("Maximum results to return"),
offset: z.number()
  .int()
  .min(0)
  .default(0)
  .describe("Number of results to skip for pagination"),
```

`limit` caps the number of results returned, must fall between 1 and 100, and defaults to 20. `offset` is the number of results to skip, cannot be negative, and defaults to 0. A call that sets neither value asks for up to 20 results from the start.